**Monitoring code must watch two moments**

Code that watches a Claude Managed Agents session for MCP authorization problems needs to cover the connection stage and the tool-call stage. With workload authorization grants (beta), a token that Anthropic can't obtain or that the server rejects surfaces differently in each. At connection the turn carries on, lacking that server's tools, and the signal is a `session.error` event. Mid-call the signal is an `agent.mcp_tool_result` event whose `is_error` is set; Java and PHP spell it `isError`, while C# and Go use `IsError`.